**How to inventory Claude Code hooks across a fleet**

To learn which hooks your organization's Claude Code sessions have active, collect `claude_code.hook_registered`. Claude Code emits this OpenTelemetry event once per configured hook when a session starts, whereas `hook_execution_start` and `hook_execution_complete` describe individual executions.

1. Turn on telemetry and the logs exporter, since events travel over the logs/events protocol:

```bash
export CLAUDE_CODE_ENABLE_TELEMETRY=1
export OTEL_LOGS_EXPORTER=otlp
export OTEL_EXPORTER_OTLP_PROTOCOL=grpc
export OTEL_EXPORTER_OTLP_ENDPOINT=http://localhost:4317
claude
```

2. Group the records by three attributes. `hook_event` is the hook event type, such as `"PreToolUse"` or `"PostToolUse"`. `hook_type` is the implementation: `"command"`, `"prompt"`, `"mcp_tool"`, `"http"`, or `"agent"`. `hook_source` tells where the hook is defined: `"userSettings"`, `"projectSettings"`, `"localSettings"`, `"flagSettings"`, `"policySettings"`, or `"pluginHook"`.

3. Treat plugin hooks separately. Records whose `hook_source` is `"pluginHook"` add `plugin.name` and `plugin_id_hash`. For a plugin outside the official marketplace and the built-in bundle, the name reads `"third-party"` unless `OTEL_LOG_TOOL_DETAILS=1`. To count distinct contributing plugins without recording their names, use `plugin_id_hash`, a deterministic hash of plugin name and marketplace that goes only to your configured exporter.

4. Set `OTEL_LOG_TOOL_DETAILS=1` if the inventory needs matchers. `hook_matcher` then carries the matcher string from the hook configuration, for hooks that have one set.

5. Split out sessions launched with `--safe-mode` by using `safe_mode`, which is `"true"` for them and `"false"` for the rest. That attribute needs Claude Code v2.1.169 or later, and it also appears on both hook execution events.